**`\n\nHuman:` and `\n\nAssistant:` in completion prompts**

`\n\nHuman:` and `\n\nAssistant:` mark the turns in the prompts that the Claude Cookbook's Pinecone retrieval-augmented generation recipe passes to `client.completions.create`. The recipe is in Python, was published February 18, 2024, and was written for the older claude-2.1 model. Each prompt is a single string that begins with `\n\nHuman:` and contains a closing `\n\nAssistant:` turn. The answer prompt shows the pattern, with `format_results` as the recipe's helper that wraps retrieved descriptions in `<search_results>` tags.

```python
def create_answer_prompt(results_list, question):
    return f"""\n\nHuman: {format_results(results_list)} Using the search results provided within the <search_results></search_results> tags, please answer the following question <question>{question}</question>. Do not reference the search results in your answer.\n\nAssistant:"""
```